**Where does Claude's note before a tool call show up?**

*My agent uses `claude-opus-5-6` with adaptive thinking through the Claude API. Before a lookup it often says something like "I'll start with the product record." I've been treating those remarks as always being text. Are they?*

Not always. A note that `claude-opus-5-6` writes ahead of a tool call can arrive in two forms. It comes as a text block, or as thinking when the note is a progress update. A logger that reads only text blocks would miss the second form.

In the Python SDK, handle both types when you loop over the response, and request `"display": "summarized"` in the `thinking` parameter so that thinking blocks have text:

```python
for block in response.content:
    match block.type:
        case "thinking" if block.thinking:
            print(f"[thinking] {block.thinking}")
        case "text":
            print(f"[text] {block.text}")
```